A seller may ask "why did [contact] fail" or "did that go through" about a Common Room run that began outside the current conversation. Claude is given three ways to look it up: by `contactId`, by `mine`, or by `workflowId`, the last located by the workflow's name through `commonroom_list_workflows`. The summary follows the usual results format, with succeeded, failed and pending counts and a table of failure reasons and fixes. The lookup uses `commonroom_list_action_logs`, as directed by the contact-actions skill of the partner-built Common Room plugin in Anthropic's knowledge-work-plugins repository.